A budget owner runs many routine agents around the clock and a few difficult ones occasionally. He wonders whether all of them need the same model.

Atlassian split the work between two model families, as Anthropic's Atlassian case study describes. It moved the platform behind its high-volume custom agents to Google's Gemini Flash family, which is now the default for those general-purpose customer agents. Claude carries the complex, long-running work. Sherif Mansour, Atlassian's Head of AI, said the company significantly reduced operational costs for customers running continuous AI workflows on its platform. He summarized the result this way: "By using Gemini and Claude through Google Cloud, we hit a rare trifecta: costs dropped, quality improved, and latency remained optimized."